An answer from a conversational AI tool is not yet a deck, a doc, a spreadsheet or an email. According to Anthropic, most AI tools work by question and answer, and the job of shaping the reply into one of those useful outputs remains manual. Anthropic named this gap in June 2026 to explain what sets apart its knowledge work agent, Claude Cowork, which takes that work on by delegation.